A sailing club's app lets Claude call a forecast function. The Java developer maintains a hand-written JSON description of that function next to a class with the same fields, and the two drift apart whenever one of them is edited.

The Anthropic Java SDK can derive a tool, meaning a function that Claude can ask to call, from the structure of an arbitrary Java class. The class name converted to snake case becomes the tool name, and the class's fields define the tool's parameters.

```java
@JsonClassDescription("Get the weather in a given location")
static class GetWeather {

    @JsonPropertyDescription("The city and state, e.g. San Francisco, CA")
    public String location;
}
```

`GetWeather` yields a tool named `get_weather` with a `location` parameter. The two annotations come from `com.fasterxml.jackson.annotation`. Add the class to a request with `MessageCreateParams.Builder.addTool(Class<T>)`, and keep it top-level or `static` nested.